**Q: `claude plugin eval --json .` fails with `--json output path must end in .json`. Why?**

Argument order is the cause. In Claude Code's `claude plugin eval` command, `--json` can take an output path, so a target placed after the flag is read as that path. Your `.` was treated as the output file instead of the plugin directory to evaluate, and it doesn't end in `.json`.

Either of two changes works. Put the target first, or give `--json` an explicit path that ends in `.json`:

```bash
# Target first
claude plugin eval . --json

# Explicit output path
claude plugin eval . --json results.json
```